To save setup time, a robotics team lets five engineers log in to one Linux box under a single username, `dev`. Several of them have begun running Claude Code there from Claude Desktop, each with their own Claude account.

This arrangement exposes their logins. In Claude Desktop's SSH sessions, which run Claude Code on a remote machine, Desktop can sign Claude Code in on that machine for the person using Desktop. The sign-in's credential is held on the remote machine. Whoever administers the machine can read it, and so can anyone who shares the user's login there. On this box, all five engineers share `dev`.

The fix is to give each person their own account on the remote machine. Separate accounts don't hide the credential from whoever administers the machine, who can still read it.